An endpoint administrator audits a developer's Mac after old desktop coding sessions were removed. The session list looks clean, but inside a repository she finds a leftover folder from one of the deleted sessions, with half-finished edits in it.

That folder is a worktree from the Code tab of Claude Desktop. Deleting a session doesn't always remove its worktree. Claude Desktop can leave it behind, for example when the worktree has uncommitted changes, when it is locked, or when it can't be removed.

Because deleting local session data is the organization's responsibility, she should check the worktree folders directly. They are usually here:

```
<project-root>/.claude/worktrees/
```

A developer's worktrees may instead be in the folder named in the **Worktree location** setting, so she looks there too.